Administrators who deliver server-managed settings and want on-device Code sessions gone from the Claude desktop app should configure that in two places: the server-managed settings and each computer. A `true` in one place can disable local sessions even where the other says `false`. In other deployments, the desktop app's default is to read a single managed source. The entry uses a JSON Boolean, `{"disableDesktopLocalSessions": true}` in `managed-settings.json`, and needs Claude Desktop v1.37937.0 or later.